To control Claude Desktop's own settings from a Claude apps gateway, take key names from Claude Desktop's managed configuration reference, for example `isLocalDevMcpEnabled`, and write them flat in a policy in `gateway.yaml`. Not every key is accepted: those Desktop reads only from MDM or local files, `bootstrapUrl` among them, are rejected when the gateway boots. The accepted keys belong in the policy's optional `desktop` block, which sits next to `cli`.